**The `feedbackSurveyRate` setting in Claude Code**

`feedbackSurveyRate` is a Claude Code setting for enterprise admins. It configures the sample rate of the session quality survey. Both the survey and this setting were added in Claude Code version 2.1.76, which was released on March 14, 2026, and the setting was described as the admin control for that rate.